Treat attaching an encryption key to a workspace as a one-way step. After the attachment, you can neither take the key off that workspace nor substitute another, so a different key means creating a new workspace with it. The lock also reaches the Terraform side: with the Anthropic Terraform provider, once a workspace uses the key, the `provider_config` of its `anthropic_external_key` resource can no longer be changed.